**Who checks the answers in an MCP elicitation form, the client or the server?**

*I assumed that once the client has the JSON schema, validation is its job and my server can use the result as is. Is that right?*

Only half of it. Form mode elicitation in the Model Context Protocol (MCP) lets a server request structured data from a user, described by a JSON schema, and the 2026-07-28 specification puts a validation recommendation on each side:

- Clients **SHOULD** validate all responses against the schema the server provided.
- Servers **SHOULD** validate that the data they receive matches the schema they requested.

Both are SHOULD-level requirements, and they are separate. A client that validates does not remove the recommendation on your server, so check the incoming data against your requested schema before using it.